**Member `tool_result` blocks for computer use and browser use**

A member result is a Claude API `tool_result` that answers a call to a tool in the computer use or browser use toolset. It has to repeat the `toolset_name` value from the `tool_use` block, and one that omits the field is rejected. Its `content` is limited to `text` and `image` blocks. Browser use results may additionally include a single `browser_state` block, and the tab-management members return that block alone.

```json
{
  "type": "tool_result",
  "tool_use_id": "toolu_01",
  "toolset_name": "computer",
  "content": [
    {
      "type": "image",
      "source": { "type": "base64", "media_type": "image/jpeg", "data": "/9j/4AAQSkZJRg..." }
    }
  ]
}
```